`BetaFallbacksParam`, `BetaMessageParam` and `MessageCreateParams` are the three imports behind a complete refusal-fallback request in the Claude API Rust SDK (the `anthropic` crate, in beta). All three come from `anthropic::types::beta::messages`. The example targets `claude-opus-5-6` with `max_tokens` of 16000, enables the server-side fallback beta, and sends through the beta client. `client` is an `anthropic::Client`, for example from `Client::from_env()`.

```rust
use anthropic::types::beta::messages::{BetaFallbacksParam, BetaMessageParam, MessageCreateParams};

let params = MessageCreateParams::new("claude-opus-5-6", [BetaMessageParam::user("Hello")], 16000)
    .add_beta("server-side-fallback-2026-07-01")
    .fallbacks(BetaFallbacksParam::Default);
let message = client.beta().messages().create(params).await?;
```